# Troubleshooting: Claude Code can't resolve plugins from a marketplace added by URL

**Symptom.** A Claude Code plugin marketplace works from a local directory. After you publish `marketplace.json` at a direct link and users add it from there, entries such as `"source": "./plugins/formatter"` no longer resolve.

**Cause.** The marketplace source, which says where Claude Code gets the marketplace file, is now of type `url`. With that type Claude Code downloads `marketplace.json` and nothing else, so no plugin directories exist for a relative path to point at.

| Marketplace source type | Relative plugin paths |
| :- | :- |
| `github`, `git`, `file`, `directory` | Resolve, because Claude Code has the marketplace's files |
| `url` | Can't resolve |
| `settings` | Rejected outright |

**Fix 1: change how the marketplace is added.** Use one of the four types in the first row and leave the entries as they are.

**Fix 2: keep the link and give every plugin an object source.** For a plugin with its own GitHub repository, use `github`. Its `repo` is written as `owner/repo`, while `ref` and `sha` are optional:

```json
{
  "name": "formatter",
  "source": {
    "source": "github",
    "repo": "your-org/formatter",
    "ref": "v2.0.0",
    "sha": "a1b2c3d4e5f6a7b8c9d0e1f2a3b4c5d6e7f8a9b0"
  }
}
```

For a plugin that lives in a folder of a larger repository, use `git-subdir`. The `path` field names the folder holding the plugin, and Claude Code installs that folder alone. The `url` field may be a full git URL or GitHub `owner/repo` shorthand:

```json
{
  "name": "formatter",
  "source": {
    "source": "git-subdir",
    "url": "https://github.com/your-org/monorepo.git",
    "path": "tools/formatter"
  }
}
```